**Q: I'm debugging what the model sees. If one browser result has my text, two download events and a tab change, what order does it all come out in?**

With the Claude API's browser use tool (`browser_toolset_20260801`), the order is fixed. Your own text comes first, then a blank line, then one line per download entry in the order they appear in `state_changes` (the events list in the `browser_state` block), and last the Tab Context footer that lists open tabs, if one is rendered.

Download lines show up on every kind of member result, including `zoom` and the tab-management members such as `switch_tab`. When a result has no `text` block, the lines become a text block of their own. Because the API writes them, your text doesn't need to mention the downloads.